**Q: Defining a struct for the Claude Dreams API `usage` object. Field names and types?**

The `usage` object on a dream (type `BetaDreamUsage`) has four fields, each a number in int32 format: `input_tokens`, `output_tokens`, `cache_creation_input_tokens`, and `cache_read_input_tokens`.

```json
"usage": {
  "cache_creation_input_tokens": 0,
  "cache_read_input_tokens": 0,
  "input_tokens": 0,
  "output_tokens": 0
}
```

These are the token counts for the dream, the asynchronous job that reads a memory store and past sessions and writes a reorganized store. The Dreams API is in beta and in research preview. Its request and response shapes are volatile and may change without the deprecation period that applies to stable endpoints, which is worth allowing for in a typed struct.